**`permissions.defaultMode` in `~/.claude/settings.json`**

`permissions.defaultMode`, placed in `~/.claude/settings.json`, sets the permission mode that every Claude Code terminal session on the machine starts in. This example selects Manual mode, whose config value is `default`:

```json
{
  "permissions": {
    "defaultMode": "default"
  }
}
```

After you save it, the next session shows `⏸ manual mode on` in the status bar. For terminal sessions, a default in a project's settings or in managed settings takes precedence over this one.